The same museum audio-guide prompt, copied character for character, was sent first to Claude Haiku 4.5 and then to Claude Haiku 5.5. The developer noticed the second count came out markedly higher and suspected the copy had picked up duplicate paragraphs.

The text is fine. Claude Haiku 5.5 has a newer tokenizer, the component that breaks text into countable tokens, and it produces approximately 30 percent more tokens than Claude Haiku 4.5 from unchanged input. As a rough illustration, a prompt of 2,000 tokens on the older model would land somewhere near 2,600.

That figure is only an estimate, since the content decides the exact increase. The guide's exhibit descriptions and its list of opening hours may grow by different amounts, so the developer should recount each prompt on Claude Haiku 5.5 before relying on a number.